# Design note: network reach of tools in Claude Desktop

An administrator who limits what Claude Desktop's tools can reach works mainly with `coworkEgressAllowedHosts`, a managed list of allowed hosts, and `disabledBuiltinTools`, a managed list of built-in tools to turn off. Two October 2026 releases changed how they behave.

**The host list became explicit.** Claude Desktop v2.37337.1 (2026-10-13) stopped adding four kinds of host to `coworkEgressAllowedHosts` automatically: the inference provider's, the gateway's, the OTLP collector's, and `api.anthropic.com`. Administrators had to list them if tools call them.

**The list gained a second consumer.** With v2.42304.0 (2026-10-15), commands in Chat's file-analysis sandbox, governed by `chatAdvancedFileAnalysisEnabled`, could reach the listed hosts. When the list was missing or empty, those commands had no network access. A host added with Cowork in mind is therefore reachable from that sandbox as well, so review each entry for both uses.

**Tool removal reached open conversations.** In v2.37337.1, a `WebFetch` or bare `Bash` entry that device management added to `disabledBuiltinTools` began to apply to Cowork and Chat conversations that were already open. The release also raised a configuration warning for a tool name spelled with underscores or hyphens, so write `WebFetch` in exactly that form.

**Artifact libraries moved into the app.** `disableNonessentialServices` stopped turning off Chart.js, Grid.js and Mermaid in artifacts in v2.37337.1, because these began to come with the app. In that release an unreadable value for `sshTransport` (beta) also began to count as `builtin`, so a deployment that depends on a particular SSH transport should confirm that its value is valid.